Claude Cowork was used mostly by people outside engineering, Anthropic reported on April 9, 2026: in its words, "the vast majority of Claude Cowork usage comes from outside engineering teams." Anthropic linked this to an earlier pattern with Claude Code, which had helped developers move from handing Claude questions to handing it whole tasks. The company said it was seeing that same shift across the entire organization with Cowork.